The root CLAUDE.md in Ahmed's repository has grown to hold step-by-step procedures for a Go service, a React app and a database layer. Most of that text is irrelevant to whatever he is doing at a given moment, and he wants each area's procedures to appear only when they matter.

Per-directory skills in Claude Code fit this need. A skill is a set of instructions that loads on demand, when Claude determines it is relevant. Any subdirectory can define skills scoped to its own stack by keeping them under a `.claude/skills/` folder inside that directory.

Ahmed moves the database procedures into a skill under `src/db/.claude/skills/` and does the same for the other areas. Each skill gets its own folder containing a `SKILL.md` file, with a name and description at the top. Claude reads those to pick a skill, and only the chosen skill's full content loads into context.